**Decision guide: workspace default, agent pin or session override?**

Claude Managed Agents (beta header `managed-agents-2026-04-01`) offers three places to set the geography that serves model requests. They differ in scope and in how they react to later changes.

| Need | Control |
|---|---|
| A whole fleet should run in the right geography | Workspace `default_inference_geo` |
| One agent's residency must never depend on the default | `model.inference_geo` on the agent |
| One session should run elsewhere | `agent_with_overrides` on `sessions.create` |

**Choose the workspace default for most of a fleet.** Agents with no `inference_geo` inherit it. The inheritance is live: the default is looked up as each model request is served, so editing it moves even sessions that are already running.

**Choose the agent pin when the guarantee has to survive changes made after the agent ships.** Setting `model.inference_geo` fixes the geography on the agent definition. The pin is validated against the workspace's residency policy and enforced on every turn. It is a better home for the guarantee than a proxy or a runbook, both of which leave it outside the system that enforces it. Reserve the pin for the agents that must be independent of the default.

**Choose the override for a one-off.** In the Python SDK, pass an object in place of the agent id:

```python
override = client.beta.sessions.create(
    agent={
        "type": "agent_with_overrides",
        "id": agent_id,
        "model": {"id": "claude-sonnet-5-5", "inference_geo": "global"},
    },
    environment_id=environment_id,
    betas=["managed-agents-2026-04-01"],
)
```

This replaces the model config for that session alone, and the shared agent resource stays as it was. An override cannot escape policy. The workspace must allow the geo, and in a multiagent roster the members must still all agree.